A security reviewer at an online auction site asks a pointed question: how does Keycloak tell a real grant from the site's self-hosted Claude Managed Agents deployment apart from some other token? Keycloak ignores the `typ` value, so the developer needs another marker.

The marker is the `platform` claim, which only workload authorization grants carry. Requiring it takes the place of the `typ` check, and two Keycloak objects enforce it:

- A client profile with a `jwt-claim-enforcer` executor that limits `platform` to `managed_agents`.
- A client policy that applies the profile, with an `identity-provider-alias` condition listing the deployment's identity provider.

To show the reviewer that it works, the developer temporarily swaps the executor's claim name for one that grants lack, such as `platform_test`. The deployment log must then show an `answer` of `invalid_request`.